An engineer on a sports statistics chatbot is running an experiment in which she wants one variable held fixed: the part of the world that serves the model calls. She has been searching for a region option on her HTTP client without success.

For Claude Managed Agents (beta), the control lives in the model config object. The field `inference_geo` takes `"us"` or `"global"` and pins the geography that serves the agent's model requests. On agent create in Python:

```python
model={"id": "claude-opus-5-6", "inference_geo": "us"}
```

The field is also applied in a per-session `model` override, so she can set it for one experimental run on session create:

```python
agent={
    "type": "agent_with_overrides",
    "id": "agent_abc123",
    "model": {"id": "claude-opus-5-6", "inference_geo": "global"},
}
```